$20, $100 and $200 per month are the subscription prices for Claude Code users listed in "A quickstart to measuring the return on your Claude Code investment", in anthropics/claude-code-monitoring-guide. The alternative it describes is pay-per-token use through the API. At the top, $200/month for intensive workflows buys Claude Max 20x; $100/month for heavy development is Claude Max 5x; and the $20/month plan, which the guide calls predictable, is Claude Pro.